Comparing ad results for the last 7 days with the prior 7 takes campaign-level spend, impressions, clicks, results and cost per result. For TikTok Ads those numbers come from `report_integrated_get`, called after `advertiser_info_get` has confirmed the account. For Google Ads they come from a CSV export the owner is asked to provide, because the Google Ads connector sits on the `ad-manager` skill. The skill that splits the two platforms this way is growth-pulse, in Anthropic's Small Business plugin, where only TikTok Ads has a native connection.